Not every charge on a Claude Enterprise organization's cost report traces back to a model. Some flat fees have none, and neither does code execution. When a cost or usage report from the Claude Enterprise Analytics API is broken down per model, these items appear in rows where the model value is empty, and the context window value may be empty too. In the response, that looks like `model: null` and possibly `context_window: null`; the string `"no-model"` fills the `model` field on some such rows before November 1, 2026 (UTC).